The call to `trace.set_tracer_provider(provider)` has a required position in a Python program that traces Anthropic SDK calls with OpenTelemetry: ahead of the first call that should be traced. It registers the tracer provider, so it belongs above that first Claude API request.

```python
from anthropic import Anthropic
from opentelemetry import trace

trace.set_tracer_provider(provider)  # first; provider is a TracerProvider

client = Anthropic()
message = client.messages.create(    # then the traced call
    model="claude-opus-5-6",
    max_tokens=1024,
    messages=[{"role": "user", "content": "Hello, Claude"}],
)
```